Two apps at a beekeeping supply company run on Claude Fable 5.1, and both hold chats long enough to need compaction, which means condensing the conversation into a summary. The hive-health advisor uses the Claude API's server-side compaction. The order assistant is older and writes its summaries in the company's own code. A new engineer asks whether both need a prompt spelling out what a summary has to keep.

Only the order assistant does. Claude Fable 5.1 responds well to explicit direction about what its summary must retain, and server-side compaction supplies that direction already. The recommended summarization instruction is for client-side compaction. In the order assistant, the engineer should use it when requesting the summary. It names six things to preserve: problems and their handling, options raised or set aside, decisions and constraints, current status, open items, and details that are hard to reconstruct.